**`schema.safeParse(block.input)` and its equivalents in a manual loop**

`schema.safeParse(block.input)` is the TypeScript way to validate a tool call's input in a manual Claude API tool-use loop, meaning one written without the tool runner. Python code uses a pydantic model or explicit type checks for the same purpose. The step is required when a tool sets `eager_input_streaming`, and a failed validation is handled exactly as invalid JSON would be. Clients reading raw SSE or using cURL first run a strict `JSON.parse` on the accumulated fragments and validate afterward.

```typescript
const checked = schema.safeParse(block.input);
```